**Q: I was taught that every chart's value axis has to begin at zero or it's misleading. Does the Data Analyst plugin apply that to all chart types?**

Not to all of them. The data-visualization skill in Anthropic's Data Analyst plugin (anthropics/knowledge-work-plugins) makes the zero baseline absolute for bar charts: they start at zero, "Always." Its reason is that a bar from 95 to 100 exaggerates a 5% difference. Line charts follow a different rule. They can have non-zero baselines, on the condition that the range of variation is meaningful. A line tracking a metric that moves within a narrow but meaningful band may therefore start above zero, while bars of the same values may not.